An audit trail of every data source consulted is one benefit claimed for announcing each MCP call beforehand and summarizing it afterward. Other claimed benefits are showing how thorough the review was, making AI decision-making transparent and explainable, and helping users see what information drives a recommendation. These claims are made by the prior-auth-review-skill, the payer prior authorization review skill in Anthropic's anthropics/healthcare repository, about its own before-and-after notifications.